Server-managed settings for Team and Enterprise logins changed in Claude Code 2.1.316, released on October 31, 2026. Two things were different afterward. Settings fetched from Anthropic's API began to apply without an approval prompt, and Claude Code began to refuse a stored copy of the settings that doesn't verify.